`Metadata-Flavor: Google` is the header sent when a Google Cloud workload requests its identity token from `metadata.google.internal`. The URL carries the `audience` and `format=full`. Piping the result to `jq` splits the token on dots, takes the second part, base64-decodes it and parses the JSON payload, so you can compare its claims with your Claude API federation rule for Workload Identity Federation. Run it inside the workload:

```bash
curl -sS -H "Metadata-Flavor: Google" \
  "http://metadata.google.internal/computeMetadata/v1/instance/service-accounts/default/identity?audience=https://api.anthropic.com&format=full" \
 | jq -rR 'split(".")[1] | gsub("-";"+") | gsub("_";"/") | @base64d | fromjson'
```